Priya runs a small bakery and wants to test whether Claude can draft her weekly newsletter before she pays anyone to build a tool for it. She has never used the Claude API and wants the shortest list of things to set up.

She needs two things. The first is a Claude Console account, which she creates at https://platform.claude.com/. The second is a credential, and she can pick either kind: a sign-in through `ant`, the command-line tool for the Claude API, or an API key.

With those in place, one request is enough to send Claude a question and get its answer. She can send it with cURL, with the `ant` CLI, or with a short program built on an Anthropic SDK. Since she isn't writing code yet, she installs the CLI, runs `ant auth login`, and sends her request with `ant messages create`.